**Why a stockout read as zero demand feeds itself**

An item that sells well empties its shelf. If the empty days are counted as days of no demand, the computed sales rate falls, so the following order shrinks and the shelf empties earlier than before. Then the loop repeats. Because of this self-reinforcing cycle, treating a stockout as zero demand is ranked as the most damaging error in the whole skill by the gotchas reference of inventory-planner, a skill in Anthropic's small-business plugin.